**What to show for each batch of grant applications**

A community foundation's dashboard redeploys while several batches of applications are being summarized. It has fetched the session's past events and must work out which batches are queued, active, paused or finished.

Each batch is a workflow run, a background multi-agent job in Claude Managed Agents (beta). Four event types give a run's state: `workflow_run.created`, `workflow_run.status_running`, `workflow_run.status_idle` and `workflow_run.status_ended`. A run that was created but has no status event yet hasn't started running, so it displays as queued.

Progress within a run comes from `workflow_run.phase_started` and `workflow_run.phase_ended`, which mark the run's stages. The created event lists the `phases`, each with an `id` and a `name` for display.

One case can mislead the dashboard: a run paused after a `user.interrupt` might still show as running, so an "active" label is uncertain once someone has interrupted the session.